Three status codes cover the outcomes of a webhook request in Zoom's Team Chat sample chatbots. A handled request gets 200 with `{ success: true }`. A failure whose error message contains "signature" gets 401 with `{ error: 'Invalid signature' }`, and every remaining failure gets 500 with `{ error: 'Internal server error' }`. The catch block writes the error to `console.error` before choosing a response:

```javascript
console.error('Webhook error:', error);
if (error.message.includes('signature')) {
  return res.status(401).json({ error: 'Invalid signature' });
}
res.status(500).json({ error: 'Internal server error' });
```

The Zoom plugin for Claude documents this try/catch around the Express `/webhook` route as the samples' common error-handling pattern.